Before v2.1.212, a symlink committed to a repository could lead Claude Code's worktree creation to write files outside that repository, because creation followed the link. Claude Code now declines to create the worktree in that situation and reports which path is symlinked. The fix is deleting the link and trying again. The refusal covers three locations: the worktree directory, `.claude/worktrees`, and `.claude`.